**`survey_name` (deprecated) on `claude_survey_created`**

`survey_name` is a deprecated string field of the `claude_survey_created` activity, which the Claude API returns from `GET /v1/compliance/activities` when an organization admin launches an in-app survey. The field is always empty, because the survey's name is no longer recorded. Use `survey_id` to identify the survey. That field holds a tagged ID such as "srvy_01HX...".